**Review: a team's Claude Code notes, checked against 2.1.359**

A teammate submitted these onboarding notes:

```
1. Local MCP servers get 30 seconds to connect.
2. Write silently replaces a file that already exists.
3. Avoid /update-config in VS Code: it uses 120,000 tokens.
4. To hide our skill names in metrics, set OTEL_LOG_ASSISTANT_RESPONSES=0.
5. Updating repairs files where PowerShell turned text into "?".
```

The comments below compare each line with Claude Code 2.1.359, released January 5, 2027.

**Line 1** is out of date. The release gave slow local MCP servers 60 seconds. Add the exceptions: the longer window doesn't apply when `MCP_TIMEOUT` is set, or when `--mcp-config` is passed in `-p` and SDK runs.

**Line 2** describes the earlier behavior. The Write tool was improved so that Claude checks whether a file exists before creating it.

**Line 3** quotes the old figure. In VS Code and the desktop app, `/update-config` dropped to about 14,000 tokens of context.

**Line 4** names the wrong variable. OpenTelemetry cost and token metrics began naming your own plugins and skills on Bedrock, Vertex AI, Foundry and gateways that you sign in to. The setting that hides the names is:

```
OTEL_LOG_TOOL_DETAILS=0
```

**Line 5** is wrong. The Windows change improved PowerShell guidance, making Claude less likely to turn non-English text into `?` when it replaces text in UTF-8 files with a BOM (byte order mark). Files that were already changed aren't repaired, so updating leaves them as they are.